`/goal` in Claude Code changed its response to fatal errors in version 2.1.234 (August 17, 2026). When a turn died on an unrecoverable error, the goal cleared itself and showed a notice, where earlier it had stayed armed. Revoked authentication, an exhausted credit balance and a context overflow are examples of the errors that triggered the clearing.